An application may need Claude to examine every possibility thoroughly, yet presenting all of them together risks overloading the model with complexity. In other cases, each piece of a task would come out better with a prompt written specifically for it. Both needs point to the same pattern: splitting the task, running the sub-tasks in parallel and combining the results, which is the parallelization workflow.